`rendering/claude-artifact.md`, from the `k12-lesson-plan-creation` skill in anthropics/k12-teacher-skills, tells Claude to plan each printed page's height before writing it, because anything rendered past a page's limits is cut off. Each page is filled before the next begins. A new page starts when the next task or section will not fit, or where `lesson.json`, the lesson's content file, starts one. A writing space or grid that is last on a page runs down to the bottom margin, and the extra height goes to the space someone writes in, never to a header.